The performance-report skill in Anthropic's Marketing plugin sets out separate metric lists for campaign reports and paid channel reports. A campaign report covers impressions and reach, click-through rate (CTR), conversion rate, cost per acquisition (CPA), return on ad spend (ROAS) or ROI, and total conversions, signups or leads. A paid channel report covers spend, impressions and clicks, CTR, CPC and CPM, conversions and CPA, and ROAS.